Before assigning reviewers, the organizer of a student hackathon wants an agent to summarize each team's repository and wants to watch the summary appear. What order should the Ruby calls go in?

Claude Managed Agents delivers a session's activity over a live server-sent events (SSE) stream, and that stream carries only events that occur after it opens. A turn therefore has three steps: open the stream, post the user message, then iterate. With the Anthropic Ruby SDK and a session that already exists:

```ruby
stream = client.beta.sessions.events.stream_events(session.id)

client.beta.sessions.events.send_(
  session.id,
  events: [{
    type: "user.message",
    content: [{type: "text", text: "Summarize the repo README"}]
  }]
)

stream.each do |event|
  # handle each event by event.type
end
```

Swapping the first two calls means anything emitted before the stream opens never shows up on it. The method is spelled `send_`, with a trailing underscore, so that it does not shadow `Kernel#send`.